**I've been running MCP servers for a while and always assumed SSE was the main transport Claude.ai builds around. Still true?**

Not according to Anthropic's draft announcement on the subject. The file `drafts/announcement-sse-deprecation.md` in the GitHub repository anthropics/claude-ai-mcp says: "Claude.ai's MCP integration is optimizing for Streamable HTTP as the primary transport." MCP is the Model Context Protocol, and SSE stands for Server-Sent Events, the transport that the draft steers new servers away from. The same document says SSE servers will continue to work, though they may see reduced functionality over time. Its status is "Draft - needs comms review", so this direction comes from a draft text.